After fifteen years in vim, Helga keeps reaching for its commands when she writes long prompts in Claude Code. Her workaround has been to draft each prompt in a separate vim window and paste it in.

Claude Code's `editorMode` setting chooses the key binding mode for the input prompt. The default, `"normal"`, gives standard key bindings. The other value, `"vim"`, gives vim-style editing with NORMAL, INSERT, and VISUAL modes.

```json
{
  "editorMode": "vim"
}
```

The key can go in any settings file: user (`~/.claude/settings.json`), project (`.claude/settings.json`), local (`.claude/settings.local.json`), or managed settings. Helga can also skip the file, open `/config`, and change **Editor mode**, which writes the key to her user settings.